**Q: Do I call `events/subscribe` before `events/poll` or `events/stream`?**

No. In the Model Context Protocol (MCP) Events extension (SEP-3415, created 2026-10-05, status Final), `events/subscribe` is used only for webhook delivery. Webhooks need an explicit subscribe step because the server has to know where to POST events, and that call supplies the callback URL.

The other two delivery modes do not need it:

- Poll (`events/poll`) is plain request/response.
- Push (`events/stream`) is a long-lived request that names the event type and arguments itself and delivers events as notifications.

Call `events/subscribe` only when you want the server to POST events to a callback URL.